**Worked Example: Tallying the People Tools in Planning Center's Listing for Claude**

The Planning Center listing in the Claude marketplace names 24 tools. Five carry the prefix `groups_` and nineteen carry the prefix `people_`. Sorting the nineteen `people_` names by the subject in each name makes them easier to recall, and a running total confirms that none is missing.

**Step 1: forms.** Four names concern forms: `people_forms`, `people_form_fields`, `people_form_submissions` and `people_form_submissions_create`. The total stands at 4.

**Step 2: notes.** Three names concern notes: `people_notes`, `people_note_categories` and `people_notes_create`. That brings the count to 7.

**Step 3: lists.** Adding `people_lists` and `people_list_results` makes 9.

**Step 4: workflows.** The pair `people_workflow_cards` and `people_workflow_categories` raises the figure to 11.

**Step 5: fields.** With `people_field_data` and `people_field_definitions`, the sum reaches 13. The similarly worded `people_form_fields` was already counted among the form tools in step 1.

**Step 6: the remainder.** Six names stand outside those five subjects: `people_search`, `people_households`, `people_background_checks`, `people_church_campuses`, `people_current_organization` and `people_tabs`. Adding them gives 19.

**Check.** The subtotals are 4 + 3 + 2 + 2 + 2 + 6, which equals 19. The five `groups_` tools bring the sum to the 24 tools that Planning Center lists for Claude.